# Interview practice: work the Anthropic PHP SDK keeps doing for you

*A candidate is asked four short questions about calling the Claude API from PHP.*

**You need every item from a paginated list. Do you write the paging loop?**
No. List responses come with auto-paginating iterators. After the beta call `$page = $client->beta->messages->batches->list(limit: 20);`, iterating `$page->pagingEachItem()` walks the current page and all that follow, making more network requests as it goes. `$page->getItems()` is limited to the current page.

**An endpoint is undocumented. Do you need a separate HTTP client?**
No. `$client->request(...)` reaches it while preserving authentication, retries and the other client features. Its named arguments are `method`, for example `'post'`, `path`, for example `'/undocumented/endpoint'`, and the arrays `query`, `headers` and `body`.

**`RequestOptions::with()` offers `extraBodyParams` and `extraHeaders` for undocumented values. What if a key matches a documented parameter?**
The extra value replaces it. For the body, the entire parameter is overwritten along with anything nested in it. For headers, even an SDK default is overwritten. Certain headers are exceptions; one is `Authorization`, which the SDK sets itself if the token comes from a CLI sign-in or Workload Identity Federation.

**How do you send a beta, and what is the rule for query parameters?**
A beta goes in the `betas` parameter of a beta method, not in an `anthropic-beta` header passed through `extraHeaders`. A query parameter is set in exactly one place, either as a documented parameter or in `extraQueryParams`.